`ga4-ecommerce-reporting`, included in the Claude marketplace plugin Google Analytics Skills – Automations.app, analyzes ecommerce activity in Google Analytics 4 (GA4). Its analysis covers purchases, checkout, products and revenue, and it relies on aggregate data. The skill has three intended uses: ecommerce KPI (key performance indicator) reviews, reconciliation and instrumentation QA (quality assurance).